**Q: Where in the error body do I look to tell a key problem from a bucket problem? Flagged message reads on the Safety Cases API are returning 400.**

Look at `error.details.error_code`. Two of its values point to one specific resource:

* `cmek_key_disabled`: your customer-managed key refused the read.
* `storage_bucket_unreadable`: your bucket refused the read.

A third value, `customer_storage_refusal_unattributed`, means that one of the two refused and Anthropic can't tell which, so both need checking.

Once you've identified the cause, fix it on the key or the bucket and send the read again. If the 400 error continues after that, contact your Anthropic account team.